An engineering manager can spare only one developer, yet she wants her company's bug-diagnosis tool to go a step further and propose the fix as a pull request. She asks whether anyone has done that with so small a team.

According to Anthropic, Sentry did so on Claude Managed Agents. Sentry paired its Seer debugging agent with a Claude agent that writes the patch and opens the PR (pull request). A single engineer built it, in weeks instead of months.

With Claude Managed Agents, a team defines the task, the tools, and the guardrails, and Anthropic runs the agent on its infrastructure and handles the agentic loop, including giving the agent an execution environment to call tools and recovering when something fails.